**Field reference: the two storage settings of an EFS workspace**

A Claude Platform workspace with Enterprise Frontier Safeguards (EFS, beta) has two storage settings in the Claude Console. One bucket of yours can be selected under both, yet the settings carry different data.

**Sealed Safety Data storage**

* *Required?* Yes. The Console can't create an EFS workspace without a bucket here.
* *Contents:* prompts, responses, and model reasoning, encrypted in Anthropic's format.
* *Readable by your team?* No, and holding the data in your own bucket doesn't change that.
* *Timing:* the selection isn't effective at once, and in the meantime the data might go to Anthropic-managed storage. Having a Legacy Zero Data Retention (ZDR) arrangement at the organization doesn't rule this out. The exception is an existing workspace on **Legacy ZDR** that gets its first bucket here; until the selection takes effect, Anthropic retains no more of that workspace's data than Legacy ZDR allowed. Otherwise, keep to test requests with no sensitive data until 10 minutes after the first new object appears under `slab/` or `safeguards-data/slab/`.

**Safety Case and Transcript storage**

* *Required?* No. Select a bucket during setup or come back to it later.
* *Contents:* Transcripts and the Safety Cases that Anthropic sends for your organization to review.
* *Readable by your team?* Yes, that is its purpose.
* *If left unset:* at **Not copied to your storage**, your team receives Safety Cases only if the organization has access to the Safety Cases API.

**Before you save**

Use by a workspace ties the bucket to this organization. Regard that tie as permanent and confirm that you picked the right bucket. Google Cloud Storage buckets have additional guidance on use in a workspace, which should be read before saving.